The on-call engineer for a library's book-search assistant wrote a log parser to sort sign-in failures by cause. The assistant trades a JWT (a signed identity token) for Claude API access, and every rejected token lands in the same bucket because the error text never changes.

That sameness is deliberate in Workload Identity Federation (WIF). When `POST /v1/oauth/token` denies an assertion, meaning the JWT that was sent, it returns `401` `authentication_error` with the message `Authentication failed`, whichever check failed. A more specific error would let a caller probe the federation rule's configuration, so the parser has nothing to extract.

The deny reason is recorded in the authentication history in the Claude Console, at https://platform.claude.com/keys/workload-identity?tab=history. An entry there might show `match_subject_prefix`, for example. A `401` with no matching entry usually means that Anthropic did not recognize the `federation_rule_id`.